A general counsel at a shipping company handles disputes and contracts in several countries, and the paperwork arrives in more than one language. She wants a single platform that can carry a matter from its first step to its last. While browsing the Claude Marketplace, she finds Legora, which is listed there as a "Legal work platform" and marked "Powered by Claude."

The headline of Legora's listing speaks to her situation: "Run matters end to end, across jurisdictions and languages." That is Legora's own description of its product. It tells her three things before she reads further. Legora is built for legal work, it runs on Claude, and Legora presents it as covering whole matters rather than a single task, without confining them to one jurisdiction or one language.